Claude Managed Agents is the path for building with Claude that offloads the most implementation to Anthropic. With it, Anthropic hosts three things for the developer: the agent loop, tool execution, and the runtime. The two alternatives, the Messages API and the Claude Agent SDK, leave more for the developer to operate.